Spellbook Associate is the part of Spellbook's Claude-powered legal product that makes complex edits across many documents at once, so that one changed term ripples correctly through an entire deal. Spellbook's library and repository features also work across large sets of documents. They index a firm's contracts and the questions it always asks of them, so a team holding, for example, 10,000 signed agreements can find exactly which ones to re-evaluate when the law changes.